**Q: I'm writing the sign-off note for our Inference hooks rollout. Can I put "file scanning verified via Test connection"?**

Leave that line out, since the test doesn't cover it. In Claude Enterprise Inference hooks, **Test connection** sends your AI security server a synthetic prompt and reports the allow or deny verdict. It sends no file frame, the kind of verdict request used for an uploaded file under the beta file checks.

An accurate note says that the server answered a test prompt. The result is no evidence that the server inspects file frames or accepts large request bodies. A server that hasn't been updated for file frames normally answers `allow` to them, so add your file rules before turning on **Check files**.